Peer company names along the bottom of a comparison figure have piled on top of one another, and the managing director reviewing it also remarks that the colors look amateurish. The analyst who built it wants two quick corrections.

The initiating-coverage skill in Anthropic's anthropics/financial-services repository lists both among the common chart generation issues in Task 4 (Chart Generation). For overlapping axis labels, the guide offers two options: rotate the labels, for example with `rotation=45`, or reduce the font size. Shrinking has a limit, because the same task's visual-quality checklist allows no font smaller than 9pt.

For colors that do not look professional, the guide recommends an established palette such as Tableau10, or custom corporate colors defined for the purpose. Whichever the analyst picks should be applied to every chart, since Task 4 asks for a color scheme consistent across all of them.